**Q: I keep hearing about the iMessage plugin and the "ralph-wiggum" plugin for Claude Code. Both are official Anthropic plugins, right? I'd like them on my work laptop, which IT manages.**

Only one of them comes from the official marketplace. The iMessage plugin for Claude Code ships in the official `claude-plugins-official` marketplace. The "ralph-wiggum" plugin is a community plugin, and community plugins are not reviewed or sanctioned by Anthropic. Since your laptop is a managed environment, check with your administrator before you install "ralph-wiggum" or any other third-party plugin in Claude Code.